**Which ID to pass after `ctx` for Bedrock memories and memory versions in Go**

In anthropic-sdk-go's beta services for Bedrock memory stores, the positional string matches the last ID in the request path. Creating a memory, listing memories and listing memory versions address the store, so `Memories.New`, `Memories.List` and `MemoryVersions.List` receive `memoryStoreID`. Reading, updating or deleting one memory with `Memories.Get`, `Memories.Update` or `Memories.Delete` requires `memoryID`. Reading or redacting one version with `MemoryVersions.Get` or `MemoryVersions.Redact` requires `memoryVersionID`.

```go
client.Beta.Bedrock.MemoryStores.Memories.New(ctx, memoryStoreID, newParams)
client.Beta.Bedrock.MemoryStores.Memories.Update(ctx, memoryID, updateParams)
client.Beta.Bedrock.MemoryStores.MemoryVersions.Get(ctx, memoryVersionID, getParams)
```